Hannah is adding video to a Windows app for a language school. She wants to show a student's face, but the call she picked switches on her own webcam instead. She used `sdk->getVideoHelper()->startVideo()`, and in the Windows Zoom Video SDK that is the expected result. Helpers are the per-feature objects fetched from the SDK, and they control only your own streams. The video-sdk skill in the partner-built Zoom plugin, from Anthropic's knowledge-work-plugins repository, counts using helpers for remote users as a common mistake.

```cpp
sdk->getVideoHelper()->startVideo();  // Starts YOUR camera
sdk->getVideoHelper()->stopVideo();   // Stops YOUR camera
```

To see the student, she subscribes to that remote user's video through their canvas, the per-user object returned by `GetVideoCanvas()`:

```cpp
remoteUser->GetVideoCanvas()->subscribeWithView(hwnd, aspect, resolution);
```

The helper calls stay in her app for turning her own camera on and off.